You can still have Claude Code (v2.1.234 or later) resume a task after a claude.ai limit resets even with automatic continue turned off, or in a situation where it holds back from waiting unprompted. At your own terminal, reaching the limit brings up a menu, once for each reset window, and its row beginning **Wait here, then continue automatically** starts the countdown. Remote Control sessions and agent team teammate sessions differ: someone at that terminal must open the menu with this command.

```text
/rate-limit-options
```